**Our older integration still sends the `user-profiles-2026-03-24` beta header. Can it update `external_user_details`?**

Not with that header. The Claude API's Update User Profile endpoint, `POST /v1/user_profiles/{user_profile_id}`, doesn't accept the `external_user_details` body parameter under either legacy beta header, `user-profiles-2026-03-24` or `user-profiles-2026-08-18`. Moving from the March header to the August one won't help.

`external_user_details` holds details about the entity a profile represents, as your platform states them. A request that updates it looks like this, with neither legacy header:

```bash
curl https://api.anthropic.com/v1/user_profiles/$USER_PROFILE_ID \
    -H 'Content-Type: application/json' \
    -H 'anthropic-version: 2026-10-21' \
    -H "Authorization: Bearer $ANTHROPIC_API_KEY" \
    -d '{"external_user_details": {"account_status": "suspended"}}'
```